After merging data from two technologies with scVI, a graduate student notices that cell states he expected to stay distinct have been blended together. He suspects that the correction removed real biology along with the technical noise, and he asks whether a different model suits the job.

The sysVI reference in the scvi-tools skill of Anthropic's bio-research plugin names his problem directly. It says that sysVI (System Variational Inference) extends scVI for three situations:

1. Batch effects are very strong, as between different technologies.
2. Standard scVI over-corrects biological signal.
3. "System" effects need to be separated from biological variation.

A system effect, in the reference's terms, is variation that comes from technology, study or lab. The student's case fits the first condition because his data span technologies, and the blending he sees points to the second, so sysVI is the model that the reference points him toward.